Google Cloud offers Claude models in a Google managed form and an Anthropic managed form, and the Anthropic Ruby SDK has a different client for each. If a project uses Claude Models on Google Cloud (Google managed), it needs the `googleauth` gem available, and the class to work with is `Anthropic::VertexClient`.